A geology student wants to find the figures in a thesis PDF by looking at each page as a picture and spotting where something is drawn. The pdf skill's reference in Anthropic's anthropics/skills repository sketches this approach as its second method of figure extraction. It uses pypdfium2, a Python binding for Chromium's PDF library PDFium, together with image processing. Each page is rendered at `scale=3.0`, converted to a PIL image and then a NumPy array, and masked to mark the non-white regions.

```python
import pypdfium2 as pdfium
import numpy as np

pdf = pdfium.PdfDocument(pdf_path)
for page_num, page in enumerate(pdf):
    bitmap = page.render(scale=3.0)
    img = bitmap.to_pil()
    img_array = np.array(img)
    mask = np.any(img_array != [255, 255, 255], axis=2)
```

The reference warns that this is simplified and that a "real implementation would need more sophisticated detection". Finding contours, extracting bounding boxes and saving the figures are left unimplemented, so the student has to write those steps.